Every write needs the user's approval, and destructive actions carry a clear flag: those are the controls that GIS Cloud says apply when Claude changes data in a user's account. The company's Claude marketplace listing adds that the connection uses account-scoped OAuth access. The name it gives this approval arrangement is the propose-confirm model, and it governs how the GIS Cloud MCP server works.